**Keycloak and workload authorization grants**

Keycloak is an open-source authorization server that lacks the `typ`, `agent_id` and `resource` checks for workload authorization grants, the JWTs that a self-hosted Claude Managed Agents deployment trades for access tokens. Normally a server that can't make every check doesn't accept grants, and Keycloak is the one exception. A dedicated Keycloak setup makes up for the missing checks and replaces steps 1 to 6 of the general seven-step procedure for trusting the deployment.